**Leaving `AWS_REGION` unset just means `us-east-1`, doesn't it? This is for Claude Platform on AWS.**

It doesn't. That fallback belongs to `AnthropicBedrock`, the client for Amazon Bedrock, which is a separate service run by AWS. Claude Platform on AWS is operated by Anthropic, and its client (`AnthropicAWS` in Python) treats the region as required and never picks one for you. Supply it through the `AWS_REGION` environment variable or as a constructor argument. Even when `us-east-1` is the region you had in mind, you have to state it explicitly. With no region available, the SDK client throws while it is being constructed, and no request goes out.